A production scheduler depends on a molded seal that only one approved vendor makes, and the last delivery leaked. She asks whether looking for a second vendor now would get new seals onto the line any sooner.

The `supplier-escape-to-alternate-source` skill in the Claude for Manufacturing plugin is frank about this. It reasons that if a part has exactly one qualified supplier and that supplier has a quality problem, production stops. Sourcing an alternate is therefore insurance. Qualifying an alternate supplier takes weeks to months, the skill says, and nothing in the chain shortens that. The value lies in starting early: the chain carries the quality finding through to an alternate-source request for quotation, so the search begins sooner even though qualification takes just as long. When only one qualified supplier exists, the skill tells Claude to flag it loudly.